A QA lead at a game studio wants an agent to click through menus and capture what appears on screen. Her team already calls several different models, and she needs to know which of them can work with the newest release of the tool before she assigns the project.

The release in question is `computer_toolset_20260801`, the version with which Anthropic's computer use tool left beta. At the general availability announcement in the claude.com changelog, Anthropic listed five models as supported with this toolset on the Claude API: Claude Fable 5, Claude Mythos 5, Claude Opus 5, Claude Sonnet 5 and Claude Opus 4.8. She can compare her team's models against those five names and pair `computer_toolset_20260801` with one of them on the Claude API. The list reflects support as stated at the time of that announcement.